**Worked Example: An In-House Team Using the Claude for Legal Gallery**

Consider a hypothetical in-house legal department adopting artifacts, the interactive tools Anthropic added to Claude for Legal on October 28, 2026.

Requests arrive first. A sales manager sends a question through Harvey Intake, built by Harvey, which gives business users one place in Claude for legal questions and requests. A routine question is answered from Legal's own guidance in Harvey. Anything else goes to a lawyer, and the reply returns in Claude.

To see its workload, the department gives Matter board its engagement letters, emails, or spreadsheets and gets one board of open matters with owner, next step, and next deadline.

A batch of contracts comes next. Playbook deviation board compares them with the company's standard terms, flags each differing clause, and sends it to whoever approves exceptions. For a set of employment contracts, a lawyer asks Tabular review for severance and non-compete terms and receives a table linked to the exact language.

On a pending deal, the team uses Obligations Checker from Foley & Lardner, which reviews agreements for both parties' obligations, helps validate expectations pre-closing, and helps track them post-closing.

For planning, Regulatory horizon scan maps upcoming regulations on a timeline based on the company's business and where it operates, ranked by impact with links to sources. Goodwin's AI Governance Benchmark benchmarks the company's approach to AI governance to surface potential gaps.

The department can work on an artifact with colleagues across the business or with clients and partners. Anthropic says the sharing settings ensure privacy and support ethical walls between teams.